**I thought any `oauth2_jwt_bearer` credential in Claude Tag was editable over the API, since the API supports that type. Ours has extra JWT claims and refuses updates.**

A supported type isn't enough. In the Claude Tag API (beta, Claude Enterprise organizations only), a Bundle credential becomes read-only when it carries a setting that the API itself doesn't have. Extra JWT claims are one such setting. A limit on HTTP methods and a port other than the API's 443 are two more examples.

With any of these in place, the credential's `read_only` field is `true`. The API can still read it, but updates and deletes return `400` with `credential_read_only`. Edit or remove the credential in claude.ai.